Priya administers Claude Enterprise for a logistics company. The finance team built a Plugin that the organization now owns, and she wants one team to have it installed while the rest of the company is handled separately. She would rather script this than repeat it by hand for each team.

The Claude API has an endpoint for this, Set Plugin Installation Setting:

```
POST /v1/organizations/plugins/{plugin_id}/installation_settings/{target}
```

It sets or changes the installation setting of an organization-owned Plugin. The setting can apply to the whole organization or to a single RBAC Group, depending on `target`. Priya calls it once with the finance group's ID and once with `organization`, sending one write after the other. The endpoint is part of the Plugins API, which only Claude Enterprise organizations can use, and it needs an Admin API key with the `write:plugins` scope.